**Q: I came across something called Playground in the Claude marketplace. What does it actually do?**

Playground is a plugin, listed at claude.com/marketplace/plugins/playground, that generates interactive HTML playgrounds. A playground in this sense is a self-contained explorer that lives in one file. It has three main parts. Visual controls let you adjust whatever you are exploring, a live preview panel shows the result, and a prompt output describes it in natural language. That prompt output comes with a one-click copy button, so you can take the text with you in a single click. If you asked the plugin for a playground on button design styles, for example, you would get one HTML file containing those controls, the preview and the copyable prompt.